**The 10%-of-household concentration flag**

A single position above 10% of a household's portfolio gets flagged as concentrated, and the number has to be described with care. It is the review's own flag, so Claude is instructed never to call it a standard or usual threshold. Alongside concentration, the same step watches for cash drag and for style drift inside an asset class. All three flags are part of drift analysis in portfolio-rebalance-review, a skill from Anthropic's Claude for Financial Advisors plugin.